**Two groups of Steadybit connector tools compared: experiments and executions**

The Steadybit connector, listed in the Claude marketplace, gives Claude tools for chaos experiments in Steadybit. Two groups are easy to confuse. An *experiment* is a design, possibly built from a template. An *execution* is a run of an experiment, with its logs and recorded metrics.

| | Experiments and templates | Executions and metrics |
|---|---|---|
| Focus | Preparing and launching a test | Examining or stopping a run |
| Tools | `create_experiment`, `create_experiment_from_template`, `draft_experiment`, `get_experiment`, `run_experiment`, `get_template`, `list_templates` | `analyze_execution`, `cancel_execution`, `get_execution`, `get_execution_artifact`, `get_execution_log`, `get_execution_metric`, `get_execution_report`, `list_execution_metrics`, `list_metric_label_values` |
| Count | Seven | Nine |

On the design side, Claude can search for existing experiment designs and read them, write a draft from a description given in plain language, and build an experiment from a template that belongs to the user. It can both start and cancel runs, which is where the groups meet: the tool named for starting is `run_experiment`, and the one named for cancelling is `cancel_execution`.

Once a run exists, the second group becomes relevant. Claude can go through a past execution one step at a time, read its logs, and query the metrics captured while it ran. The connector additionally lets Claude pull reliability advice and service risk reports. According to the listing, a user can ask why an experiment failed and receive an analysis that rests on the actual run data rather than on guesswork.